An admin who needs step-by-step instructions for setting up Claude Enterprise should turn to help center articles. A question about the company's own setup has a different destination: an AI assistant located in organization settings. It can be asked only if the organization has it, and its name is the account advisor.